**Q: How does an MCP server announce that it serves skills, and what am I signing up for when I do?**

Add the extension to the `extensions` field of the server's capabilities. SEP-2640, the Skills Extension created on 2026-04-23, uses SEP-2133 extension negotiation with the key `io.modelcontextprotocol/skills`:

```json
{
  "capabilities": {
    "extensions": {
      "io.modelcontextprotocol/skills": {
        "directoryRead": true
      }
    }
  }
}
```

An empty object as the value means support with no optional features. The `directoryRead` setting shown here is the optional one, for servers that implement `resources/directory/read`.

Declaring the extension commits the server to two methods: `skills/list`, which enumerates its skills, and `skills/get`, which returns one skill by URI. The server MUST also declare the `resources` capability, which the snippet above does not show.